A deal team member sees that a draft acquisition profile overruns two pages and asks what goes first. The Corp Dev (Corporate Development) template of the S&P Global plugin's tear-sheet skill fixes the order, and each cut is made completely before the next begins:

1. Omit the Ownership Snapshot entirely.
2. Reduce the Customer Analysis prose under Revenue Mix to 2 sentences max.
3. In Valuation Context, cut the interpretive paragraph and keep the peer comp table, which compares similar companies.
4. In Precedent Transactions, keep the "not available" note, removing it if space-critical.
5. Cut the Capital Structure prose and keep the table.
6. Compress each Strategic Fit Analysis bullet to 2-3 sentences max, without removing the section.

The order applies when content exceeds 2 pages, the template's target length.